`file_id` values come in two kinds when files are used with Claude Managed Agents (beta). One identifies the original Files API upload. The other is created at mount time and references the instance of that file inside the session. The field is written `fileId` in Java, `fileID` in PHP and `FileID` in C# and Go. Session copies of this kind are not counted against your Files API storage limits.